**Code review: a chat service that uses client-side fallback**

The pull request adds Claude Platform's client-side fallback middleware (beta) to a multi-turn chat service. The middleware is meant to retry refused requests on the models that the author listed. The reviewer left four comments.

**1. Wrong namespace.** The send function calls Messages outside the beta namespace. The middleware lets those calls pass untouched, so the service would never see a retry. Please switch to the beta method:

```
client.beta.messages.create
```

**2. `fallbacks` is still in the request.** The request builder sets the `fallbacks` parameter, and the client now has the middleware too. Both do one job, and the SDK rejects the combination with an error before anything is sent. Either delete `fallbacks` from the request or route those requests through a client that has no middleware.

**3. No state is passed between turns.** The middleware's state object is what records which model answered. This branch leaves it out, so each new turn would start at the first model again. Keep one state object for the conversation and send that same object with every request in it.

**4. Watch the second client.** The service builds two clients, and their fallback lists differ in length. When you fix comment 3, don't hand one state object to both. A state that has been shared with a middleware that has a longer list makes the SDK report that the state's index is out of bounds. Give each client a state of its own.